**How to set up the Email Agent demo and follow its project conventions**

Anthropic's Email Agent demo, part of the claude-agent-sdk-demos repository on GitHub, shows AI-powered email management in a client built on Claude and the Claude Code SDK. Its README warns that it should only be run locally on a personal machine. The application stores email credentials in plain text environment variables, has no authentication or multi-user support, and is not designed for production security standards.

**1. Gather the prerequisites.** You need the Bun runtime (the README also accepts Node.js 18+), an Anthropic API key, and an email account with IMAP access enabled.

**2. Read the project file.** `email-agent/CLAUDE.md` holds the instructions that the project gives to Claude, and it consists of two lines:

```
- the subagents are in @agent/.claude/agents
- always use bun in this project
```

The first line tells Claude where the demo keeps its subagents, namely the `agent/.claude/agents` directory. The second makes Bun the tool that Claude is always to use when working in this project.

**3. Install dependencies and create the environment file.** From the `email-agent` folder, these commands match the Bun rule:

```bash
bun install
cp .env.example .env
```

**4. Add your credentials to `.env`.** Gmail requires an App Password in place of the regular account password, and app passwords require 2-Factor Authentication to be enabled.

**5. Start the application.**

```bash
bun run dev
```

Then open `http://localhost:3000` in a browser.

The README offers `npm install` and `npm run dev` as alternatives for steps 3 and 5. Using the Bun commands yourself keeps your setup on the same tool that CLAUDE.md assigns to Claude.